**I assumed the Mary plugin for Claude was only a search over matter documents. Is there anything else in its tool list?**

Search is a small part of it. Mary's Claude Marketplace listing names 17 tools, and two of them begin with "search": `search_matters` and `search_workspaces`. The other 15, grouped by the verb in their names, are:

- Five "get" tools: `get_audit_trail`, `get_document_index`, `get_draft_templates`, `get_matter_summary` and `get_workspace`.
- Two "render" tools: `render_search_results` and `render_workspace`.
- Two with the "assistant" prefix: `assistant_reply_to_elicitation` and `assistant_wait_for_run`.
- Six others: `analyze_bank_statements`, `ask_fact_explorer`, `create_chronology`, `draft_document`, `export_workspace` and `query_workspace`.

Names such as `create_chronology` and `draft_document` fit the plugin's tagline, "Organise, extract, draft, and verify the facts of your matter."